**Q: We just moved to a newer Claude model and kept our old system prompt untouched. Worth revisiting, or leave it alone?**

Revisit it. A prompt audit means reviewing your prompts against the Claude model you are running now. Anthropic tried it on two model upgrades and saved 14% on both. Neither lost quality, one gained some, and the runs were faster because they needed fewer tool rounds.

While the prompt is open, consider a second edit: ask for shorter answers. In Anthropic's tests that instruction produced 39% fewer output tokens, which worked out to about 13% lower cost. It also had no quality cost, and responses came back faster. Both changes are made in your prompt text, with the same model and architecture.